A hobbyist who learns best from working code wants to see a complete Zoom bot for Linux before writing his own, and he also wants the vendor's own documentation open beside it.

The Zoom plugin's `meeting-sdk/linux` skill links to two Zoom sample repositories on GitHub. For raw recording there is `zoom/meetingsdk-linux-raw-recording-sample`, at https://github.com/zoom/meetingsdk-linux-raw-recording-sample. For headless bots, which run without a GUI, there is `zoom/meetingsdk-headless-linux-sample`, at https://github.com/zoom/meetingsdk-headless-linux-sample.

The official documentation for the Zoom Meeting SDK for Linux is at https://developers.zoom.us/docs/meeting-sdk/linux/, and the API reference is at https://marketplacefront.zoom.us/sdk/meeting/linux/. If his goal is capturing audio and video himself, the raw recording sample is the closer match; if he first wants a bot that runs on a server without a screen, the headless sample is.